A local historian named Agnes has been adding scanned parish records, transcripts and reports to a Claude project for months. She worries that the collection is becoming more than Claude can hold at once, and she has started planning how to split it into several smaller workspaces.

Before splitting, she should know that projects scale automatically. When a project's knowledge approaches the context window limit, meaning the amount of content Claude can take in at once, Claude automatically enables RAG mode. RAG stands for retrieval-augmented generation: Claude switches to searching the project knowledge and pulling in only what is relevant. This expands the project's capacity by up to 10x while maintaining response quality. Agnes does not have to switch anything on, since the change happens by itself as her uploaded knowledge nears the limit. The expansion is "up to" 10x, so capacity grows considerably but is not unlimited.